StockPilot's reorder-policy skill, from Anthropic's `anthropics/cwc-workshops` repository, describes when to move stock between warehouses if one is low and another has surplus. A transfer is the right path when three conditions hold: the surplus warehouse has more than 30 days of cover for itself, the 3–5 day transfer beats the best supplier lead time, and the quantity needed is about 200 units or fewer. WH-CENTRAL is the default warehouse to transfer from.